Tomás runs legal operations at a software company. Before the lawyers let Claude assess incoming court demands, they ask him which files it reads, since they want the analysis to reflect their own cases and house conventions.

The subpoena-triage skill in Anthropic's claude-for-legal repository (litigation-legal plugin) loads three things. The first is the subpoena itself, which the user provides by path or drops into the session. The other two are:

```
~/.claude/plugins/config/claude-for-legal/litigation-legal/matters/_log.yaml
~/.claude/plugins/config/claude-for-legal/litigation-legal/CLAUDE.md
```

The matter log, `_log.yaml`, is used to look up related matters and to check legal hold status. `CLAUDE.md` supplies the landscape (the regulators the company deals with), the house privilege conventions and the escalation norms. Tomás can tell the team that the cross-check against existing matters draws on the log, and that privilege and escalation handling draw on `CLAUDE.md`.